"Where do I set the host and the time limit?" asks a developer of a photography shot-list app for iPad. She had planned a small settings struct of her own to hold the model, the credential and the API address for Claude.

In Claude for Foundation Models, the beta Swift package for Apple's Foundation Models framework, those settings go to the initializer of `ClaudeLanguageModel`, the package's entry point. The `name:` argument takes a `ClaudeModel` value such as `.sonnet5` or `.opus5_5`, and `auth:` takes the credential:

```swift
let model = ClaudeLanguageModel(
  name: .opus5_5,
  auth: .apiKey(ProcessInfo.processInfo.environment["ANTHROPIC_API_KEY"] ?? "")
)
```

Three more parameters are accepted. `baseURL` defaults to `https://api.anthropic.com`, so calling that address needs no entry. `timeout` answers her time-limit question, and `serverTools` is there for server-side tools. The `.apiKey` mode is meant for development.